**Q: I heard compaction is the moment to make cache-breaking changes on the Claude API, so I put them on the request that sets it off. Is that the right one?**

You are one request early. Anthropic tested this in August 2026 with a triage agent on Claude Sonnet 5 and the 5-minute cache, switching from low to default effort and adding one tool. With both changes on the request that triggered the first compaction, the summarization pass wrote the 81,000-token context to the cache instead of reading it. That pass cost $0.21 USD, against $0.04 USD when the changes waited for the first request after compaction. Sessions cost $0.92 USD (six sessions) against $0.75 USD (five sessions), at list prices.